**Worked example: an unattended search for speedups**

A developer with a slow Claude API application invokes the claude-api skill's latency subcommand before stepping away:

```
/claude-api latency-optimize find what you can, I'm away, spend up to $10
```

An unattended search is one of the intended ways to use the workflow, alongside a single question, a single idea, a list of options or a documentation link. The developer sets the scope and the stopping point, and the six ground rules apply unchanged.

"Find what you can" is a request for changes, which would normally allow uncommitted edits in the working tree. Because the developer is away, a stricter rule takes over. The workflow copies the project into a temporary directory that it can already write to, and it makes and times every change there. It creates no branch and makes no commit, and the application's own files are not modified.

The $10 budget approves each billed run that fits inside it. Once the next run would exceed that amount, the workflow does not run it, as nothing past the budget has been approved. If the developer had earlier agreed to start a sibling workflow, that sibling's sign-offs and billed runs would still need their own yes.

Suppose that this project has no eval, meaning no test of answer quality. The workflow then can't declare any change a win. It presents each one as a proposal and marks the timings "quality not checked".

On returning, the developer finds a patch file for each change, with the timing code delivered as a patch too, and can apply or discard them individually.